**Q: Experienced with AWS, new to the Anthropic Java SDK. Does it pick up my region from the environment automatically for Claude in Amazon Bedrock?**

Only when you call `BedrockMantleBackend.fromEnv()`. Without that call, the Java SDK doesn't read the environment for the `bedrock-mantle` endpoint. Pass the result as the client's backend:

```java
import com.anthropic.bedrock.backends.BedrockMantleBackend;
import com.anthropic.client.AnthropicClient;
import com.anthropic.client.okhttp.AnthropicOkHttpClient;

void main() {
    AnthropicClient client = AnthropicOkHttpClient.builder()
        .backend(BedrockMantleBackend.fromEnv())
        .build();
}
```

`fromEnv()` resolves the region with the [default AWS Region provider chain](https://docs.aws.amazon.com/sdk-for-java/latest/developer-guide/region-selection.html). That chain looks beyond environment variables: your AWS config file and EC2 instance metadata are also checked, so the region can come from either of them.